A DevOps contractor has the cloud resources up and the API key stored, yet the agent's code is still only on her laptop. The infrastructure README of anthropics/riv2025-long-horizon-coding-agent-demo, the archived AWS re:Invent 2025 demo, gives the remaining steps. From the project root she builds the image, tags it with the `EcrRepositoryUri` stack output, logs in to ECR (the AWS image registry) and pushes:

```bash
docker build -t claude-code-agent:latest .
ECR_URI=<EcrRepositoryUri>
docker tag claude-code-agent:latest $ECR_URI:latest
aws ecr get-login-password --region us-east-1 | \
  docker login --username AWS --password-stdin $ECR_URI
docker push $ECR_URI:latest
```

The last step forces a new deployment so that the ECS service uses the image she pushed. It takes the cluster and service names from the stack outputs:

```bash
aws ecs update-service \
  --cluster <EcsClusterName> \
  --service <EcsServiceName> \
  --force-new-deployment
```